**Q: How does my server know when to begin handling a Zoom RTMS stream?**

A webhook tells it. Processing in Zoom Realtime Media Streams (RTMS) is event-triggered, as the `zoom-rtms` skill in the partner-built Zoom plugin for Claude puts it: your backend waits for an RTMS start webhook event, and stream handling begins only after that. For meetings the start event is `meeting.rtms_started`, for webinars it is `webinar.rtms_started`, and for Video SDK sessions it is `session.rtms_started`. The skill's JavaScript quickstart with the `@zoom/rtms` SDK follows the same pattern, registering a handler through `rtms.onWebhookEvent` and creating an `rtms.Client` only when one of those start events arrives.